The browser use tool is the alternative to consider on Claude Platform when web fetch cannot handle a page. Web fetch currently does not support websites dynamically rendered with JavaScript. Browser use is a client tool: your application drives a real browser and sends page text or screenshots back to Claude as tool results. It suits pages that need JavaScript rendering, clicking or form filling.